The consent template in the corporate-legal `/written-consent` skill of Anthropic's claude-for-legal repository begins with a title, a date and a preamble. The preamble says that the signers are all of the members of the board or committee, that they act by written consent in lieu of a meeting, and under what legal authority they act.

```
UNANIMOUS WRITTEN CONSENT
[OF THE BOARD OF DIRECTORS / OF THE [COMMITTEE NAME]]
OF [COMPANY NAME]

[Date]

The undersigned, constituting all of the members of the
[Board of Directors / [Committee]] of [Company Name], a [State] [corporation /
limited liability company] (the "Company"), hereby adopt the following
resolutions by written consent pursuant to [Section X of the [State] General
Corporation Law / applicable operating agreement], in lieu of a meeting:
```